# Tracing two thread failures through three setups

A message thread (beta, header `message-threads-2026-08-12`) lets the Messages API hold a conversation briefly so that later requests carry only new messages. What your code sees when a thread fails depends on which SDK component sent the request. Take three setups:

- **A:** the SDK thread helper with default settings.
- **B:** the same helper created with `continue_unthreaded`.
- **C:** the beta tool runner, running on its thread.

**Trace 1: the API answers `thread_unsupported_request`.** In setup A the error travels up to the application, as `thread_fingerprint_mismatch` also does by default. Setup B absorbs it and sends that turn, and each turn afterward, with no `thread` field. Setup C needs no configuration to do likewise, since the runner's thread already uses `continue_unthreaded`: it re-sends the failed turn unthreaded and stays unthreaded for the rest of the loop.

**Trace 2: `thread_not_found` comes back twice.** The helper reacts to the first 404 by replaying the full conversation. If the continue request immediately after that replay gets `thread_not_found` again, the conversation is one the API can't store. Setup B drops `thread` from that turn onward. Setup A ends up replaying the entire conversation on every turn.

Moving from A to B happens when the helper is created, and the option name follows each language's style.

```python
thread = client.beta.messages.thread(
    model="claude-opus-5-6",
    max_tokens=16000,
    unsupported_request_behavior="continue_unthreaded",
)
```

```typescript
const thread = client.beta.messages.thread({
  model: "claude-opus-5-6",
  max_tokens: 16000,
  unsupportedRequestBehavior: "continue_unthreaded",
});
```

The helper requires Python `anthropic` 2.2.0 or TypeScript `@anthropic-ai/sdk` 1.2.0, or a later release.